**I plan to seed a Claude Managed Agents session with lots of documents and two outcomes. What limits should I check before calling create?**

Drop one outcome first, since two will fail. With `initial_events`, the list of events seeded at session creation in Claude Managed Agents (beta), these conditions reject the create request:

- More than one `user.define_outcome` event returns a 400.
- A `user.define_outcome` event with no `rubric` returns a 400.
- More than 100 file-sourced `document` content blocks returns a 400.
- A request body over 32 MB returns a 413.

The document limit counts across the whole list, so spreading 120 file-sourced documents over three `user.message` events still exceeds it. A rejected request creates no session.